# Questions and Answers: Seeing Open Gaps in the Regulatory-Legal Plugin

The regulatory-legal plugin in Anthropic's claude-for-legal repository surfaces compliance gaps, the differences between a regulation and a company's policies. These answers cover how its gap-surfacer skill and reg-change-monitor agent keep those gaps visible.

**Where does an overdue gap show up first?**
It goes at the top of the reg-change-monitor agent's digest. The digest also states the gap count and how old the oldest open gap is.

**Who sends reminders to gap owners?**
The agent runs the due-date reminder check and sends any outstanding Slack notifications. Each send still needs the user's confirmation after a preview, as the gap-surfacer skill requires.

**How often can an owner be reminded?**
The cap is one reminder per gap in each 7-day period.

**What happens without Slack?**
If the Slack MCP connection is not configured, the skill sends no Slack notifications and flags the matter in the status report.

**When is a dashboard offered?**
Claude is instructed to offer one when the tracker surfaces more than about 10 open gaps, or any time the user asks. For gap tracking, it has three parts: counts by severity, a timeline ordered by due date, and a sortable grid with owner, status and last-touched date.

**How does the skill's output end?**
It closes with a next-steps decision tree, as defined under `## Outputs` in CLAUDE.md. The five default branches are draft the X, escalate, get more facts, watch and wait, and something else. Claude is told to customize them to the output just produced, since they are "a starting point, not a lock-in." The lawyer chooses the branch.